# `mcp-proxy` stopped starting after an edit: finding the bad key

**Symptom.** You edited the configuration of `mcp-proxy`, the proxy in the Claude Enterprise MCP tunnel stack, applied the change, and the proxy no longer starts.

**First suspect.** The proxy refuses to start when its configuration holds a key that it doesn't recognize. This `config/mcp-proxy.yaml` has such a key, along with a second mistake:

```yaml
routes:
  tickets: https://tickets.internal.example:8443/mcp
upstream:
  tls:
    include_system_cas: true
loglevel: debug
```

The last line should read `log_level`, which accepts `debug`, `info`, `warn` or `error` and is `info` by default. The route is also written incorrectly. `routes` maps a route name to `scheme://host:port`, and a path such as `/mcp` is not allowed. The corrected file:

```yaml
routes:
  tickets: https://tickets.internal.example:8443
upstream:
  tls:
    include_system_cas: true
log_level: debug
```

**What else to compare.**

1. Check spelling against the field names: `routes`, `upstream.allowed_ips`, `upstream.tls.ca_file`, `upstream.tls.include_system_cas` and `log_level`. Each dot stands for a nested key, as the YAML above shows.
2. Confirm that `routes` is present. It has no default and is the only required field.
3. Remember whose settings these are. They configure `mcp-proxy` itself and don't configure a forward proxy.
4. Check the location. Docker Compose reads the fields from `config/mcp-proxy.yaml`. A Helm deployment takes them under `gateway.config` in `values.yaml`.

**Finish.** An edit on a running install has to be applied, so apply the change again once the file is corrected.